# How to plan a large Message Batches job that uses web search

The web search tool gives Claude access to live web content, and it can be included in requests sent through the Message Batches API. These steps suit a job such as looking up recent news for thousands of companies.

1. **Budget searches at the regular rate.** Moving a search into a batch does not change what the search call costs. Web search tool calls in the Message Batches API and in ordinary Messages API requests are priced identically.

2. **Look up your limit before submitting.** Open the Rate limits page in the Claude Console at https://platform.claude.com/spending/rate-limits. Your organization's web search rate limit is displayed there.

3. **Leave slack in the schedule.** The Message Batches API throttles web search requests in order to protect capacity that is shared. The throttle works per organization. As a result, a big batch that triggers many searches might take longer to complete, so avoid scheduling the next stage of your pipeline tightly behind it.

4. **Consider how many searches the job triggers.** The throttle applies to web search requests, so the expected number of searches is the figure to compare with the limit you found in step 2.

5. **Ask for more room if needed.** When the limit is too low for the job, contact sales from the same Rate limits page to request a higher one.

If a search-heavy batch is finishing slowly, throttling is a likely explanation, and the Console page shows the limit your organization currently has.